**Q: We'd like to reproduce Anthropic's November 2026 experiment on edits after a compaction. What settings did it use?**

The November 9, 2026 test sent Messages API requests on the Claude API to Claude Opus 5.5 and Claude Fable 5.2. Its configuration was adaptive thinking, `high` effort, no caching, one tool defined, `tool_choice` set to `none`, and `prefix_mismatch_behavior` set to `"error"`. Compaction, which summarizes the context at a token threshold, had a trigger of 50,000 tokens, and a first request of about 55,700 tokens crossed it.

On Claude Fable 5.2, the first large conversation's reply held no thinking block. A second conversation replaced it, with a harder question, a higher `max_tokens`, and custom compaction `instructions`, and only that second one counts.